The server that screens Claude prompts at a car rental company is going offline for an hour of maintenance. Its owner recently extended screening to attachments and is hunting for a separate outage setting for uploads.

The existing setting covers both. File checks, the Inference hooks beta for Claude Enterprise organizations (some can't use it), share their configuration with prompt checks: one endpoint, one signing secret and one **Failure handling** setting. When the AI security server doesn't answer a file check, **Failure handling** determines what happens to the claude.ai upload. That is the setting to review before the maintenance window.

Three scoping controls reach file checks as well: shadow mode, the rollout percentage and **Limit by role**. The owner should account for them when working out which members' uploads the outage affects.